A developer building an expense-audit assistant has a tool that fetches one employee's spending. Checking 20 employees takes 20 model round trips and fills the context with line items. She wants Claude to loop over the lookups itself and keep only the overspenders.

Programmatic tool calling fits this job. Claude writes code that calls her tool inside the code execution container, filters the results there, and only the final output enters the context window. She uses it through the Messages API, with the code execution tool at version `code_execution_20260120` or later.

The feature works only on select models, so she checks her model first. On the Claude API, Claude Opus 5.6, Claude Sonnet 5.6 and Claude Haiku 5.5 are among the supported models. Claude Haiku 4.5 is not supported.